**Worked example: a database MCP server without session-dependent tools**

A Model Context Protocol server used to hide `query` and `list_tables` until the model called `connect_database()`, after which both appeared in `tools/list`. SEP-2567 (created 2026-03-11) no longer permits this. Results of `tools/list`, `resources/list` and `prompts/list` MAY change over time, for example after a new deployment, but MUST NOT vary per-connection or as a side effect of other requests on the connection.

*Step 1.* List all three tools unconditionally.

*Step 2.* Have `connect_database()` return a state handle, a server-minted string that names the state, and have the other tools take it as `connection_id`:

```jsonc
// → tools/call
{ "name": "connect_database", "arguments": {} }
// ← result
{ "content": [{ "type": "text", "text": "Connected: conn_x7k2q9" }],
  "structuredContent": { "connection_id": "conn_x7k2q9" } }
// → tools/call
{ "name": "list_tables", "arguments": { "connection_id": "conn_x7k2q9" } }
```

*Step 3.* Express the dependency in each tool's input schema and description. A `query` call lacking a valid `connection_id` fails with an error that directs the model to call `connect_database()` first.

*Step 4.* State how long the handle lasts in the description of the tool that creates it. Handles outlive connections by design, and the model never sees a policy kept only in server documentation. The SEP's sample for a shopping server reads "returns a basket_id; baskets expire after 24h idle".

*Step 5.* If the state needs settings, accept them at creation. The SEP's illustration favors `create_context(cluster="staging")` over `create_context()` followed by `set_cluster(ctx, "staging")`, since one round-trip replaces two and nothing is left half-configured.

Steps 4 and 5 follow the SEP's non-normative guidance for servers.